Vision input, structured outputs and effort settings that include `low` and `max` are all reported as supported for one model whose Claude Models API response also shows a million-token context window (`max_input_tokens` of 1000000) and up to 128000 output tokens (`max_tokens`). The matching capability keys are `image_input`, `structured_outputs` and `effort`. That model is Claude Opus 4.8, with the ID `claude-opus-4-8`.